# Worked Example: Three Plugin Counts That Disagree

An administrator at a Claude Enterprise organization has three numbers in hand. The publishing pipeline's log shows 14 plugins uploaded. A Python script built on the Plugins API prints 31 lines. A usage report names several plugins that are on neither list.

```python
client = anthropic.Anthropic()

plugins = client.organization.plugins.list(owner_type="organization", limit=20)

for plugin in plugins:
    print(f"{plugin.id}: {plugin.name}")
```

As in Anthropic's examples, the Enterprise Admin API key is read from the `ANTHROPIC_API_KEY` environment variable. The Python SDK places these endpoints under `client.organization`. The equivalent is `client.Organization` in C# and Go, `client.organization()` in Java and Rust, `$client->organization` in PHP, and `ant organization` in the `ant` CLI.

**Why 31 lines when `limit=20`?** The loop fetches additional pages automatically. Wherever the SDK or the CLI does that, `limit` is the page size and places no ceiling on the total. The same holds for `Limit` in C# and Go and `.limit()` in Java and Rust.

**Why 31 and not 14?** The inventory is not a log of pipeline uploads. Members and administrators can add plugins in claude.ai, so the list may hold entries that no pipeline created.

**Why does the usage report show unfamiliar names?** It comes from the Analytics APIs, which report which plugins and skills members use and how often. Their coverage includes plugins that Anthropic publishes, and the Plugins API leaves those out of its inventory.

The administrator keeps all three numbers and labels them by what they measure: uploaded by the pipeline, inventoried by the Plugins API, and used according to the Analytics APIs.